According to Anthropic's 2026 Agentic Coding Trends Report, AI is expanding what individual engineers can do, letting them work across frontend, backend, databases and infrastructure. The report says this expansion of capability enables tighter feedback loops and faster learning. It also claims that tasks which once required weeks of cross-team coordination can become focused working sessions.